**Approving desktop actions without seeing the display**

Any approval logic for a Claude desktop agent works from limited evidence: a tool name such as `double_click` and the input sent with it. The screen is not part of what arrives, so the logic cannot work out whether a given point holds a Send button or empty space. That logic lives in the callable passed as `confirm`, which decides whether each call is approved or refused. Both the computer toolset and the browser toolset accept it (beta, Python and TypeScript SDKs).

```typescript
// MyDesktop is your driver class.
const desktop = new MyDesktop(display, { confirm });
```